Revoking or disabling a customer-managed key (CMEK), the key you hold for Anthropic to encrypt your data with, affects both requests and decryption on Claude Platform. Provided the key has taken effect, requests to the workspace begin to fail up to an hour after you revoke or disable it. Anthropic loses the ability to decrypt data protected by the key within about an hour of the key being disabled.